A consistent format for messages between a Zoom App's main client and meeting instances is what the Zoom plugin's zoom-apps-sdk skill recommends. In its example, outgoing messages go through `send(type, data = {})`, which posts `JSON.stringify({ type, data, timestamp: Date.now() })`. Incoming ones reach a single `onMessage` handler with a `switch`. The type strings (`request-settings`, `settings`, `state-update`, `action`) are held in a constant object named `MessageType`.

```javascript
zoomSdk.addEventListener('onMessage', (event) => {
  const { type, data } = JSON.parse(event.payload);

  switch (type) {
    case MessageType.REQUEST_SETTINGS:
      send(MessageType.SETTINGS, currentSettings);
      break;
    case MessageType.STATE_UPDATE:
      applyState(data);
      break;
    case MessageType.ACTION:
      handleAction(data);
      break;
  }
});
```